**Q: How does Claude learn where to send the issuer URL during express admin setup? I assumed it reads a path from our authorization server metadata.**

It learns the address from your token response. In express admin setup for Enterprise Managed Auth, the feature that lets Claude Team and Enterprise organizations auto-connect users to an MCP connector, Claude exchanges the authorization code at your token endpoint. Your reply must name the setup endpoint in an extra field, `ema_setup_endpoint`:

```json
{
  "access_token": "setup-access-token",
  "token_type": "Bearer",
  "expires_in": 300,
  "scope": "ema_issuer:manage",
  "ema_setup_endpoint": "https://auth.example.com/ema/trusted-issuer"
}
```

That value has to be an `https` URL on the same origin as your issuer, token endpoint, or MCP server. Don't return a refresh token. What belongs in your metadata is the `ema_issuer:manage` scope, listed in `scopes_supported`.